# Design note: automation that runs around and inside Claude Code

Automation built on Claude Code meets environment variables from two directions. Claude Code sets some for its subprocesses to read, and the operator sets others to change what a launcher or Agent SDK app receives.

**Detecting a child process.** `CLAUDE_CODE_CHILD_SESSION` equals `1` in subprocesses spawned through the Bash, PowerShell, and Monitor tools, in hook commands, and in status line commands, starting with Claude Code v2.1.172. An MCP server that Claude Code launches over stdio cannot use this signal, because the variable is not set for those subprocesses.

**Linking back to a session.** While a session has an active Remote Control connection, Bash tool and hook command subprocesses receive `CLAUDE_CODE_BRIDGE_SESSION_ID` (v2.1.199 or later). It holds the `session_` form of the session's ID, which is also the identifier in the `claude.ai/code` URL. The variable is removed when the connection ends, so scripts should treat it as optional. For cloud sessions the variable to read is `CLAUDE_CODE_REMOTE_SESSION_ID`.

**Keeping launch scripts stable.** With `CLAUDE_CODE_DISABLE_ADVISOR_TOOL=1`, the advisor tool is disabled, `/advisor` is unavailable, and a configured `advisorModel` is ignored. A script that passes `--advisor` still runs without errors, as the flag is accepted with no effect. A clean launch with that flag therefore does not show that the advisor is active.

**Handling a missing field.** `CLAUDE_CODE_DISABLE_AGENT_PROGRESS_SUMMARIES=1` (v2.1.318 or later) ends the requests that write subagent progress summaries such as "Running auth module tests". In the API request event, those requests show `query_source` as `agent_summary`. Subagents keep working without the summaries. Because the variable overrides `agentProgressSummaries`, an Agent SDK app passing `true` should be ready for subagents' `task_progress` events that lack the `summary` field.